**Q: How does `k12-check-for-understanding` decide whether a math standard is conceptual or procedural?**

The standard's own verbs settle it. Anthropic's skill calls this classification the aspect of rigor, and its math reference gives Claude this mapping:

- *understand*, *explain*, *represent* → conceptual
- *fluently*, *compute*, *solve* → procedural
- *use … to solve real-world problems* → application
- a standard spanning two of these → Mixed, with a statement of which item covers which

Claude labels the result in the meta block, the part of the output that describes the check for the teacher. The label has consequences for the build: it drives the format of each item, the representation used, and what counts as a good distractor, meaning a wrong answer choice in a multiple-choice item.